Jonas, a backend developer at a small publisher, runs his own identity provider and assumes that naming the intended recipient of a token is enough to decide who gets Claude API access. His draft federation rule, the object that binds an external OIDC identity to Anthropic, has a `match` with only `audience` in it.

That is not sufficient. `match` lists the conditions that the verified JWT must satisfy, and it needs at least one of `subject_prefix`, `claims` or `condition`. A wildcard-only `subject_prefix` like `*` does not count, and neither does an `iss` entry in `claims` that equals the issuer's own `issuer_url`.

Jonas adds a real claim beside his audience:

```json
{
  "match": {
    "audience": "my-audience",
    "claims": {"event_name": "push"}
  }
}
```

Every populated matcher field must pass, so a token now needs both that audience and that claim.